**Is the Console form the only route to higher limits, or can I email our rep?**

*We already talk to an Anthropic account representative regularly. Platform is Claude Models on Google Cloud (Anthropic managed).*

Going through your rep is fine. Any organization on this offering can contact its Anthropic account representative or sales at https://claude.com/contact-sales.

For some organizations, that's the only route. The **Request higher limits** form in the Claude Console isn't usable if the organization has any one of these:

* HIPAA readiness enabled
* A zero data retention (ZDR) arrangement
* Customer-managed encryption keys (CMEK) turned on

Such an organization either sees **Contact sales** on the **Rate limits** page or gets an error when it sends the form.